**Q: I wrote "@Claude !restart please, you've gotten confused" in a thread and Claude Tag just answered me like a normal message. Why didn't it run the command?**

The extra words are the cause. Six Claude Tag commands only count as commands when nothing follows them: `!help`, `!configure`, `!restart`, `!status`, `!mute`, and `!unmute`. Add anything else to the message and Claude handles it as an ordinary prompt, which is what happened with your "please, you've gotten confused."

Send the command by itself:

```text
@Claude !restart
```

The same rule applies to the other five, so `@Claude !mute` mutes a thread, while `!mute` followed by a sentence of explanation is read as a regular prompt.